The phrase `Circular $ref detected` identifies a schema problem in a Claude API request that uses programmatic tool calling, where Claude's code calls your tools from a code execution container. It appears inside the message of a `400 invalid_request_error` and points to two things being true of one custom tool. First, the tool's `input_schema` has a recursive `$ref`, meaning a reference cycle such as a schema that refers to itself. Second, its `allowed_callers` includes a code execution tool version like `code_execution_20260120`. Tools with such a cycle cannot be enabled for programmatic calling.